**Q: I've collected several old finals from my professor. What can the Law Student plugin actually pull out of them?**

That material suits `exam-forecast`, a skill in the Law Student plugin on the Claude marketplace. The listing says it analyzes past exams from the same professor to surface patterns, and it names four kinds. They are subject weighting, recurring issue-spot traps, favored hypo types (hypos are hypothetical fact patterns), and the policy-vs-doctrine mix. The skill also forecasts likely emphases. Its analysis is described in terms of exams from the same professor.